**Attribution lines versus break patterns**

Attribution lines and break patterns describe preserved-thinking damage at two different grains. A pattern is a general kind of cause. An attribution line is narrower: a single edit to already-sent history, traceable to a single site in the code. On Claude API models with preserved thinking, such as Claude Mythos 5.2, these edits invalidate later `thinking` blocks. A harness (the code that builds requests) that has grown over time usually makes several such edits on one request. When that happens, work is planned and tracked by attribution line and not by pattern.